A freelance writer covering finance tools comes across a Schwab connector in the Claude marketplace. Before describing it, she needs to know what the business behind the name does and whom it serves.

The listing for the Schwab Advisor Services connector includes that description. Schwab Advisor Services™ provides custody, trading and the support services of Charles Schwab & Co., Inc. ("Schwab"), which is a member of SIPC. It provides them to independent investment advisors and to Charles Schwab Investment Management, Inc., abbreviated CSIM. This matches the connector's stated audience: advisors who custody with Schwab Advisor Services, who can connect Schwab Advisor Center® information to Claude. The listing also marks the connector for professional use only, so the writer should present it as a tool for advisors.